Mechanics using a bike-shop assistant work with three kinds of stored material: a service manual PDF, a photo of a worn cassette, and a dataset of repair times. All three were uploaded with Claude's Files API, and the developer is unsure how to point a Messages API request at each one. The `file_id` from the upload goes in one of three content block types: `document`, `image`, or `container_upload`.

The manual, like any PDF or plain text file, takes a `document` block:

```json
{
  "type": "document",
  "source": {
    "type": "file",
    "file_id": "file_011CNha8iCJcU1wXNR6q4V8w"
  }
}
```

The photo takes an `image` block:

```json
{
  "type": "image",
  "source": {
    "type": "file",
    "file_id": "file_011CPMxVD3fHLUhvTqtsQA5w"
  }
}
```

The dataset belongs in a `container_upload` block, which sends a file to the code execution tool for data analysis or visualization.